The study protocols suggested in Claude Academy's AI Fluency for Students course include one for writing and one for reading comprehension. A study protocol is an approach the student gives an AI learning partner, such as Claude, for a particular learning need. The writing example reads "Help me develop my own arguments through questioning". The reading comprehension example reads "Ask me to explain key concepts in my own words".